A rightsholder's name may not stay private after a copyright report about a Claude user. If Anthropic takes action on the report, it may share with the affected user both the rightsholder's name and the work identified by the filer. The user, provided Anthropic can identify them, is also informed of the action and of the reasons behind it through Anthropic's notification to the affected user.